**Q: Sending the entire file to Claude for every single chunk sounds ruinously expensive. Has anyone put real numbers on it?**

Anthropic did, in the Claude Cookbook guide "Enhancing RAG with Contextual Retrieval" (September 13, 2024). When it generated context for its 737-chunk codebase dataset with prompt caching, 70-80% of input tokens were read from cache. The guide reported that this reduced an ingestion job of about $15 to about $3.

The saving came from caching each full document and reusing it across that document's chunks. Contextualization is also a one-time cost at ingestion, not a cost on every query. Those dollar figures belong to that dataset in September 2024, and the price of a cache read differs by model, so another corpus or model will produce different totals.